**Project permissions for handing over a private project in Claude Team and Enterprise**

Project permissions are the way a member of a Claude Team or Enterprise organization passes on work held in a private project. The member has two options. One is to adjust the permissions so that everyone in the organization can edit the project. The other is to invite specific users and grant them "Can edit" permissions. The change matters because other members cannot access a project left private once the member is removed from the account.